# Key assertions across eight account types

The audit-support skill, part of the finance plugin in Anthropic's knowledge-work-plugins repository, pairs eight account types with their key assertions for SOX 404 work. Assertions matter in the skill's method because scoping identifies the relevant ones, and a control's design is judged by whether it prevents or detects a material misstatement in the relevant assertion. Reading the skill's list one assertion at a time shows how widely each applies.

Completeness is the most widespread. It is listed for revenue, inventory, fixed assets, accounts payable, accrued liabilities, equity and financial close/reporting. Accounts receivable is the only one of the eight types without it.

Accuracy appears five times: for revenue, accounts payable, accrued liabilities, equity and financial close/reporting.

Existence is a key assertion for four types, namely accounts receivable, inventory, fixed assets and accounts payable. Valuation also applies to four: accounts receivable, where the skill writes it as "Valuation (allowance)", along with inventory, fixed assets and accrued liabilities.

Rights is assigned to accounts receivable and fixed assets. Presentation is assigned to equity and to financial close/reporting. Occurrence and cut-off are listed for revenue alone.

Two patterns follow from these lists. Fixed assets carry the same three assertions as inventory (existence, valuation and completeness) with rights added. Equity and financial close/reporting share an identical set of completeness, accuracy and presentation, given in a different order.

The skill assists with SOX compliance workflows and does not provide audit or legal advice.